**Q: I've run a few offshore rewrites. Surely LG CNS could have handled that construction company's system by adding cheaper developers instead of using Claude Code?**

Anthropic's case study on LG CNS says offshore development did not change the math, because dozens of developers writing in parallel against a poorly documented codebase makes consistency harder.

The system was a Korean construction company's 20-year-old project management system (PMS), covering everything from winning an order through final settlement. It had to move to a modern stack by a fixed deadline and on a tightly constrained budget. According to the case study, conventional delivery would have needed at least twice the available time and money, at an estimated cost of several billion Korean won. LG CNS validated its Claude Code approach on this real customer system.